Bouquets get dispatched through a florist's chat assistant, whose `place_order` tool charges a card and books a van. Its developer wants faster replies and also wants to compute tool results inside the loop.

Both wishes touch features of the Claude SDK tool runner (beta) in Python and TypeScript that can execute calls from a failed turn. A failed turn is one that stops with `schema_enforcement_failed`, which models later than Claude 5.5 can report in the rare case that output doesn't match its schema.

The first feature, `generate_tool_call_response()` (TypeScript: `generateToolResponse()`), runs those calls, so invoke it only when the stop reason is `tool_use`:

```python
for message in runner:
    if message.stop_reason != "tool_use":
        continue
    tool_response = runner.generate_tool_call_response()
```

The second, `run_tools_eagerly` (TypeScript: `runToolsEagerly`), can run a complete call before the turn stops. It should stay off for tools with side effects, and `place_order` is one.